An IT administrator at a secondary school gets a forwarded message from a history teacher, with the note "Is this really from the company that makes Claude?" He looks it over and still feels uneasy, and he wants to know where to take the concern.

The place to go is the "How to Get Support" guide in the Claude Help Center. Anthropic points anyone who is concerned about an email they received to that guide, which lays out the options for further assistance. Before opening it, he can check the sender: all of Anthropic's marketing emails come from addresses ending in anthropic.com or claude.com. Replying to an official Anthropic marketing address is not a way to raise the concern, since those addresses are outbound only and their inboxes are unmonitored.